**`anthropic.ToolParam`: home of two non-beta tool features**

In Anthropic's Go SDK, `anthropic.ToolParam` is the struct that defines a custom tool for the Claude API. Besides `Name`, `Description` and `InputSchema`, it carries the settings for two further features: programmatic tool calling through `AllowedCallers`, and tool input examples through `InputExamples`. Each is an ordinary struct field. Neither lives under a beta namespace, and neither calls for a beta header on the request.

```go
{OfTool: &anthropic.ToolParam{
    Name:           "lookup_order",
    InputSchema:    anthropic.ToolInputSchemaParam{Properties: map[string]any{"order_id": map[string]any{"type": "string"}}},
    AllowedCallers: []string{"code_execution_20260120"},
    InputExamples:  []map[string]any{{"order_id": "A-1001"}},
}},
```

A tool that sets `AllowedCallers` also needs `CodeExecutionTool20260120Param` declared next to it.